Before deploying a monitoring sensor into Cowork's virtual machine, an endpoint engineer at an insurance broker has three worries: how it gets installed, whether a tampered package could slip in, and whether it might halt employees' tasks. Anthropic's Endpoint Detection and Response (EDR) integration for Cowork, in beta as of November 5, 2026, is set up by admins through device management on macOS and Windows. Each time the virtual machine starts, Claude verifies the sensor package's signature from the EDR vendor before installing it. Sensors run in detection mode, meaning they report activity to the security team and don't block it. The integration works with supported EDR vendors only, so the engineer should first confirm that his vendor appears in the Help Center list.